A consultant reviewing a client's agent design assumes that the biggest model should always do the planning while a smaller one carries out the steps. A colleague asks whether any company has done it the other way round.

Box has, according to Anthropic's Box case study. In the Box Agent, Box's AI agent, Claude Sonnet typically interprets the request, searches Box for source files and assembles context, while file generation often goes to the more capable Claude Opus; the case study gives no version numbers for either. This flips the common pattern of using the larger model as planner and a smaller one as executor. The reason is where the difficulty sits in Box's workload: orchestrating over Box content is well-bounded, while producing a document that looks right demands more from the model.